**Q: I keep seeing "Financial Analysis" in the Claude marketplace. What is it, exactly?**

Financial Analysis is a plugin in the Claude marketplace. Its listing describes it as a set of "core financial modeling and analysis tools" and names six areas: DCF, comps, LBO, 3-statement models, competitive analysis, and deck QC. DCF stands for discounted cash flow, comps is short for comparable company analysis, and LBO means leveraged buyout. Deck QC refers to quality checks on presentation decks, such as looking through a pitch deck for errors. The plugin therefore covers both the building of financial models and the checking of finished materials.